Over a slow satellite link, a ship's engine-room assistant has uploaded its entire conversation on turn after turn since one early backup answer. It uses Claude API message threads (beta header `message-threads-2026-08-12`), which normally send only new messages, and retries with identical `model` and `fallbacks` values.

Sticky routing can explain the pattern. It begins after a create request, or a request without `thread`, falls back. For about an hour, later create requests for that conversation that include `fallbacks` might go directly to the fallback model, and the requested model isn't tried. None of those turns is stored, and every answered one restarts the hour, so the full upload can recur on each turn.

To get a stored thread at once, create one with `model` set to the `model` in the `fallback_message` entry of `usage.iterations`, without `fallbacks`, using parameters that model accepts. That thread stays on the fallback model.